Halfway through redesigning a caching layer, Aisha wants to try a second approach in Claude Code while keeping the first going. She used to copy the whole project folder so that the two attempts would not edit the same files.

The `/fork` command, which forks the current session, removes the need for that copy. Claude Code 2.1.221 (August 4, 2026) changed sessions forked with `/fork` to create a new worktree of their own. A worktree is a separate git working directory for the same repository. Before that release, a forked session worked in the original session's checkout.

On 2.1.221 or later, Aisha runs `/fork` and pursues the second approach there. She should look for the fork's edits in its new worktree, since it is no longer working in the original checkout.